Chen is preparing a Java harbor-logistics service, where Claude drafts berth notices, for Claude API version `2026-10-21`. He has set `com.anthropic:anthropic-java` to 3.0.0. Two other Anthropic lines in the build, `anthropic-java-google-cloud` and `anthropic-java-mcp`, still show older numbers, and he wonders whether they follow their own schedule.

They go with the core artifact. Version 3.0.0 of each of these pairs with `anthropic-java` 3.0.0:

- `anthropic-java-bedrock`
- `anthropic-java-vertex`
- `anthropic-java-aws`
- `anthropic-java-foundry`
- `anthropic-java-google-cloud`
- `anthropic-java-mcp`

Chen moves the two he uses to 3.0.0 in the same upgrade, adds his breaking-change fixes, and tests before releasing. A Java project that calls a model numbered 4.6 or lower on Amazon Bedrock stays on its current SDK version for those calls, as Bedrock offers `2026-10-21` only for Claude 4.7 and later.